The classifier behind Claude Code's auto mode can be told which repos, buckets and domains an organization trusts, and that information changes what it blocks. Before filling in the `environment`, `allow`, `soft_deny` or `hard_deny` fields, an admin should read the important warnings about them in the Configure auto mode guide. On Claude for Teams and Claude for Enterprise plans, this configuration can be sent to clients through server-managed settings as an `autoMode` block.